Keys an app fetched earlier may no longer include the one that signed a new ID token, because Anthropic's signing keys for Sign in with Claude (beta) rotate. When the header's `kid` (the key) and `alg` (the algorithm) match nothing in hand, the app holds off on rejecting the token. Rejection follows only if no key matches after another fetch from the discovery document's `jwks_uri`.